**If we limit SSO to people in our SCIM directory, does that apply to absolutely everyone? And which field confirms the limit is on?**

The field is `sso_restricted_to_scim_directory_members`, found in each entry of the `identity_providers` setting from the Compliance API's `GET /v1/compliance/organizations/{organization_id}/settings`. It reports whether sign-in through that identity provider (IdP) connection is confined to the people whom the connection's SCIM directory lists as active.

Two groups fall outside the restriction: primary owners and parent organization owners. The value is reported separately for each connection, so check every entry. `identity_providers` describes the parent organization and is returned only to API keys that are not restricted to a single organization.